**Are the Bash permission changes for `< file` redirections from Claude Code 2.1.232 still in place in 2.1.233?**

No. Claude Code 2.1.233 reverted two Bash permission changes from 2.1.232: the one for input redirections (`< file`) and the one for Cygwin-style symlinks on Windows. The 2.1.233 changelog entry said that "a narrower version will return in a later release".

A Windows regression from 2.1.232 was fixed in 2.1.233 as well. Auto mode had been stopping repeatedly to ask for manual approval on ordinary Bash commands of this form:

```bash
cd <dir> && <command> > file
```